**Keeping saved logins readable in Claude Desktop**

Dana administers Claude Desktop for an infrastructure team whose sandboxed commands depend on saved SSH and cloud logins. She heard that Claude Code had started hiding those and wondered whether her users were affected.

Claude Code 2.1.341 (December 9, 2026) stopped sandboxed commands from reading such logins by default, but it paused that hiding in Claude Desktop. The pause had two exceptions, where the logins were still hidden: with telemetry off, and on third-party providers where Claude Code's own settings turn on the sandbox.

To keep access, Claude Desktop admins were told to set `sandbox.credentials.preset` to `"none"` in managed settings. That advice carried a warning: without `parentSettingsBehavior: "merge"`, any setting there turns the sandbox off. Dana therefore needs `parentSettingsBehavior: "merge"` along with the preset if she wants the sandbox to stay on.